Students using a study-planner app can swipe away notes that the agent saved about their coursework. The developer wants each removal to state which version of the text the student was looking at, and tried copying the guard object from the app's edit code.

Each note is a memory, meaning a text document in a Claude Managed Agents (beta) memory store. DeleteMemory removes one by its `mem_...` ID:

```http
DELETE /v1/memory_stores/{memory_store_id}/memories/{memory_id}
anthropic-beta: agent-memory-2026-07-22
```

The copied object, `precondition` (`{"type": "content_sha256", "content_sha256": ...}`), is accepted only by UpdateMemory. DeleteMemory instead takes an optional parameter named `expected_content_sha256`, where the app supplies the SHA-256 hash of the content that it expects the memory to have. Since the parameter is optional, a delete request is also valid without it.